**How to move old code past the early breaking changes in the Anthropic Java SDK**

Java code written against an alpha or early 0.x build of the Anthropic Java SDK (`anthropic-sdk-java`) crosses up to four breaking releases on its way to 0.8.0. Find the version your project pins, then handle each later step in order.

1. **Crossing 0.1.0-alpha.7 (2025-01-14).** Review every place that handles query parameters, because this release switched the query params objects to `QueryParams`. It also added the message batch delete endpoint.
2. **Crossing 0.1.0-alpha.10 (2025-01-29).** Update calls that work with unions, the types whose value is one of several variants. Variant methods and variables were renamed. The same release added citations support, a `close` method on the client, and `_queryParams` and `_headers` methods.
3. **Crossing 0.6.0 (2025-03-05).** Retest any request that is sent as multipart form data, since that implementation was refactored and the change was marked as breaking. This version also introduced access to raw responses and granular timeout configuration.
4. **Crossing 0.8.0 (2025-03-13).** Fix imports and type references. Classes moved into subpackages and their names were shortened, so an old reference may be wrong in its package, its class name, or both.

A project pinned at 0.5.0 needs only steps 3 and 4, and a project pinned at 0.7.0 needs only step 4. Reaching 0.8.0 does not end the work for a project that targets a much newer version: 2.0.0 (2025-05-22) contained breaking changes of its own, covering class names and auto pagination.